**Q: What kinds of patterns is marketing-monday supposed to spot when it combines sales, reviews, and competitor news?**

The marketing-monday skill in Anthropic's Small Business plugin has Claude read its three inputs together and find where they explain each other. It names four connections that usually matter. Sentiment sliding while revenue holds is the early warning that shows up in revenue two months out. A competitor's price move against a product whose margin is already thin is "a decision, not a note." A falling win rate with strong lead volume, plus review complaints about response time, is "one story told twice." A growing list of customers who have gone quiet, alongside a new competitor location, is "churn with a named cause."